# Troubleshooting: an MCP server is missing from a Claude Desktop SSH remote session

**Symptom:** a user connects Claude Desktop to an SSH host, where the session's Claude Code engine runs, and an MCP server that should start on that host is absent.

**Start with Claude Desktop's policy.** `isLocalDevMcpEnabled`, `managedMcpServers`, `allowedPluginMcpServers`, and `deniedPluginMcpServers` determine which servers load, and they work remotely just as they do in a local Code session.

**If the server comes from a marketplace plugin:**

- The host needs SFTP, without which Claude Desktop can't copy the plugin.
- The server's command has to work on the host as well as on the device, where local Code sessions start it.
- The session can refuse a plugin's local servers unless `isLocalDevMcpEnabled` is `true` and `allowedPluginMcpServers` is unset.
- The host itself can keep the server out. Look for a `managed-mcp.json` file there, and for `disableSideloadFlags`, `allowedMcpServers`, or `deniedMcpServers` in the host's Claude Code managed settings. A setup in which your organization starts Claude Code on the host itself can have the same effect.

**If a user added the server under Settings > Developer:** read its command. On a Linux or macOS host, Claude Desktop omits a server whose command is a path under a macOS or Windows folder, such as `/Applications/` or `C:\`.

**If the server is in Claude Code's own configuration on the host:** compare its name with those of your managed MCP servers. A match means that the session never loads it, and no message explains why. Copying a managed server into that configuration is not a way to run it on the host.